**Our onboarding pipeline already sets up each new team's tooling. Is granting Claude that team's repos for Slack something it should handle too?**

That's one of the cases the Claude Tag Bundle repositories API is meant for. A Bundle can give Claude GitHub access wherever it's attached in Slack, and the API (beta, Claude Enterprise organizations only) suits three situations:

- A pipeline grants or removes a team's repositories, as yours would.
- You keep the list of repositories that Claude can use from Slack under version control.
- You want Claude to read a repository but not write to it.

If the change happens only once, skip the code and edit the Bundle in claude.ai.